Listing Agent Skills in the container is only part of a Messages API request; code execution must be declared too. Output from a skill, such as a presentation, arrives like any other code execution file, as a `FileID` for `client.Files.Download`. One tool entry that satisfies the requirement in the Anthropic Go SDK is `OfCodeExecutionTool20260521`.

```go
// request field
Tools: []anthropic.ToolUnionParam{
    {OfCodeExecutionTool20260521: &anthropic.CodeExecutionTool20260521Param{}},
},

// b is a code execution result block in response.Content
for _, output := range b.Content.Content {
    fileIDs = append(fileIDs, output.FileID)
}

// for each id in fileIDs
file, err := client.Files.Download(ctx, id, anthropic.FileDownloadParams{})
```